**Survey feedback on our current bot boils down to "it's like talking to a vending machine." If conversation quality is our top priority, is that a reason to pick Claude?**

Yes. Prioritizing natural, nuanced conversation is one of the considerations for choosing Claude over other LLMs in Anthropic's customer support agent guide. The reasoning is that Claude's sophisticated language understanding allows more natural, context-aware conversations, which the guide characterizes as feeling more human-like than chats with other LLMs.

That comparison is Anthropic's own description. It sits beside two other considerations in the same guide: often receiving complex, open-ended queries, and needing scalable multilingual support. A team whose main complaint is robotic-sounding chat matches the conversation-quality consideration directly.